**First-week briefing: four things a TypeScript developer should know about prompt caching**

Prompt caching lets the Claude API resume from a prompt prefix it has already processed, which lowers cost and latency for prompts with consistent elements.

**1. You ask for it.** A Messages API request is cached only if it contains `cache_control`. The quickest route is to add `"cache_control": {"type": "ephemeral"}` at the top level of the request body, and the system then applies the breakpoint to the last cacheable block. For finer control, put `cache_control` on individual content blocks.

**2. One confusing error has a short fix.** If you see `TypeError: Cannot read properties of undefined (reading 'messages')`, look for this call in the TypeScript code:

```typescript
client.beta.promptCaching.messages.create(/* ... */);
```

An SDK upgrade or an outdated example is the typical cause. Remove `beta.promptCaching`:

```typescript
client.messages.create(/* ... */);
```

**3. "Beta" applies to one API and not the other.** On the Messages API, prompt caching has the status Available. On Managed Agents, its status is Beta. All models are covered in both cases, so a colleague who says "caching is in beta" is right only about Managed Agents.

**4. The retention status comes with a condition.** Prompt caching is eligible for zero data retention (ZDR), and restrictions apply to Covered Models. The endpoint named for this data handling is `/v1/messages`. When you describe the feature to someone else, give the eligibility, the Covered Models restriction and the endpoint together.